**Checking a workspace's rate limits from AWS or Google Cloud**

A team that reaches Claude through Claude Platform on AWS, or through Google Cloud (Anthropic managed), can read a workspace's rate limits on that platform. The host and the credentials change from one platform to another: AWS requests are signed with AWS keys, Google Cloud requests carry a gcloud token, and requests to `api.anthropic.com` carry an Anthropic API key. The operation behind all of these requests is the Claude API's beta List Workspace Rate Limits endpoint, called as `GET /v1/organizations/workspaces/{workspace_id}/rate_limits`.